# Three questions a vaulted secret must pass in Claude Managed Agents

Claude Managed Agents keeps secrets in vaults, outside the sandbox where the agent's code runs. With an `environment_variable` credential, the sandbox holds only an opaque placeholder, and the real value replaces it at egress, as the request leaves. This credential type requires Anthropic-managed egress, so self-hosted sandboxes do not support it.

```json
{
  "display_name": "Notion API key for sandbox",
  "auth": {
    "type": "environment_variable",
    "secret_name": "NOTION_API_KEY",
    "secret_value": "ntn_your-secret-here",
    "networking": {
      "type": "limited",
      "allowed_hosts": ["api.notion.com"]
    },
    "injection_location": { "header": true, "body": false }
  }
}
```

**Can the sandbox reach the host?** The credential does not decide this. The session's environment does: its networking must be `unrestricted`, or its own `allowed_hosts` must list `api.notion.com`.

**May the secret go to that host?** The credential's `networking` field answers. It takes `{"type": "limited", "allowed_hosts": [...]}` or, when the domains cannot be listed ahead of time, `{"type": "unrestricted"}`. The limited form is strongly recommended, since the key then never travels to an unauthorized host.

**Which part of the request receives it?** The optional `injection_location` object, placed beside `networking` inside `auth`, has two booleans, `header` and `body`. It works independently of `allowed_hosts`, and one setting covers every host on that list. In the example, the Notion key is substituted into headers and never into bodies.

The first two questions are easy to confuse because both layers use the name `allowed_hosts`. The credential's list selects the requests that use the secret, while the environment's list selects the requests that are permitted at all. If the domain is absent from either layer, the secret-substituted request fails.